Overstappen.nl is a plugin listed in the Claude marketplace. According to its listing, the plugin helps users compare Dutch energy contracts directly in their chat. The listing is written in Dutch and carries the tagline "Vergelijk en bespaar op je vaste lasten", which translates to English as "compare and save on your fixed costs".